**Q: I run a small credit team and just came across D&B Finance Analytics on the Claude marketplace. Is it meant for people like us, or is it more of a developer thing?**

Teams like yours are its named audience. The Claude marketplace listing for D&B Finance Analytics says it is for finance and credit teams, and it names five things those teams can do with it: verify businesses, evaluate financial and predictive risk, speed up credit decisions, monitor the health of a portfolio, and take action. According to the listing, that work happens through AI assistants, agents and enterprise applications. Before you plan around it, note that the listing also says a D&B Finance Analytics license is required.